Marisol is building a home-automation assistant that displays control panels sent by device makers' servers. A panel can trigger actions such as opening a garage door, and she wants the homeowner to confirm before a panel sets anything in motion.

MCP Apps, an optional extension to the Model Context Protocol (MCP), allows for this. Among the security mitigations in SEP-1865 (created 2025-11-21, Final) is user consent: hosts can require explicit approval for UI-initiated tool calls, meaning calls to a server's tools that start from the interface.

Her assistant is the host, and the panel's requests reach it as JSON-RPC messages from a sandboxed iframe. When one of them is a tool call, the assistant can ask the homeowner for approval before proceeding. The SEP words this as something hosts can require. She should check the current specification for changes made after finalization.